An Android app hosting Zoom Virtual Agent in a WebView needs a place to apply its URL policy. The partner-built Zoom plugin, a Claude plugin in Anthropic's knowledge-work-plugins repository, names two mechanisms for that job in its `virtual-agent/android` skill: multi-window callbacks, which are optional, and `shouldOverrideUrlLoading`.